# Code review: a server's `completion/complete` handler

A teammate has added completion, the Model Context Protocol (MCP) feature that suggests argument values for prompts and resource templates, to a server targeting specification version 2026-07-28. The handler takes whatever `value` arrives, collects every match in alphabetical order, and returns them all to any caller. For an invalid prompt name it returns an empty list. A sample result looks like this:

```json
{
  "resultType": "complete",
  "completion": {
    "values": ["pyside", "python", "pytorch"]
  }
}
```

**Shape.** The structure is valid. A CompleteResult holds a `completion` object with a `values` array, and both `total` and `hasMore` are optional.

**Size.** Returning every match can break the limit, since a response carries at most 100 values. After truncating, the handler can set `total` to the number of available matches and `hasMore` to `true`.

**Order and matching.** Servers SHOULD sort suggestions by relevance, so alphabetical order should be replaced. Fuzzy matching SHOULD be implemented where appropriate.

**Errors.** An invalid prompt name SHOULD produce JSON-RPC error `-32602` (Invalid params), and so should missing required arguments. Internal errors map to `-32603`. The remaining standard code, `-32601` (method not found), covers an unsupported capability.

**Security.** These items block approval because they are MUST requirements: validate all completion inputs, implement appropriate rate limiting, control access to sensitive suggestions, and prevent information disclosure through completion. The handler currently validates nothing, has no rate limit, and serves all matches without an access check.